**A mid-conversation system message is cacheable**

In the Claude Messages API, a mid-conversation system message that isn't turn-scoped (it has no `clear_at: "next_user_message"`) becomes part of the stable history once it is in the conversation. It can therefore be cached. On the next turn, move the `cache_control` breakpoint past it, or let automatic caching do that, and the message is read from cache like any other turn.